Kwame, a systems engineer at a furniture retailer, is drawing a diagram of the desktop assistant that his team rolled out against Amazon Bedrock. He doesn't know how many arrows should carry chat text or where the history lives.

His deployment is Claude Desktop on third-party (3P) mode, which routes model inference through a configured provider. With Amazon Bedrock or Google Cloud's Agent Platform as that provider, the app sends conversation content only to the configured inference endpoint and stores it on the local device. Kwame draws one arrow for conversation content, from laptop to endpoint, and marks storage on the laptop. Amazon Bedrock governs data handling at his endpoint; Google Cloud would govern it on Agent Platform. The compliance posture of the deployment is determined by the inference provider and by the device environment that the retailer controls.